The finance director of a mid-sized retailer keeps seeing the same item in engineering's budget requests: years of cleanup work that nobody has had time to do, plus side projects rejected as too costly.

Anthropic's 2026 Agentic Coding Trends Report predicts that long-running agents, which work autonomously for extended periods, will change the economics of software development. In its forecast, projects that were formerly non-viable become feasible. Technical debt, the backlog of deferred fixes that piled up for years because no one had time for it, gets systematically eliminated by agents working through those backlogs. The report extends the same logic to new ventures: it predicts that entrepreneurs will use agents to go from an idea to a deployed application in days instead of months.